Ingrid is replacing the hard-coded values in a real-estate listing widget's stylesheet and wants to know which ones Claude can supply: only colors, or also typefaces, corner rounding and line thickness.

For an MCP App, the answer is in `styles.variables`, a field of the `hostContext` object that Claude passes during `connect()`. It contains CSS custom properties in seven families: `--color-background-*`, `--color-text-*`, `--color-border-*`, `--color-ring-*`, `--font-*`, `--border-radius-*` and `--border-width-*`. After `applyHostStyleVariables` from `@modelcontextprotocol/ext-apps` writes them onto `:root`, her CSS references them directly, with fallbacks so that the widget stays readable outside a host:

```css
.card {
  border: var(--border-width-regular, 0.5px) solid var(--color-border-primary);
  border-radius: var(--border-radius-md, 8px);
}
```

The Style variables part of the MCP Apps design guidelines lists every variable with its light- and dark-mode value.